A sourcing specialist has two chats open and updates her supplier tracker in both. She worries that the second save will wipe out the first. Claude for Manufacturing, a reference plugin in anthropics/claude-plugins-official that is not actively maintained, covers this for its private Open work page. If a publish is refused because a newer version exists, the skill re-reads the page, runs `install` on it, re-runs only this run's `put` (the command that changes one block or entry) and publishes again. It never forces. After two refusals it stops and prints the block, marked not saved. The wording of the reply is also controlled: the skill says "saved to your Open work page" only after `saved` returned `ok: true` in that run. Otherwise it prints the block and the form, marked *Not saved to your Open work page: [reason]*.